The `<classification_analysis>` section is the first part of the response format in the improved ticket-classification prompt on Anthropic's AI agents solutions page. It holds the reasoning: quotes from the ticket, each category's relation to the ticket, arguments for and against each category, and a ranking of the top 3 most likely categories. The answer comes afterward in this block:

```
<classification>
<category>Your chosen category goes here</category>
<reasoning>A concise summary of your reasoning for choosing this category</reasoning>
</classification>
```